**Is the `fields.json` file for non-fillable PDFs in the research-agent PDF skill just a flat list of fields?**

No. In FORMS.md for the PDF skill of the research-agent demo (anthropics/claude-agent-sdk-demos), `fields.json` is an object with two top-level keys. The `pages` key holds a list of entries, each with `page_number`, `image_width` and `image_height`, where the dimensions are those of the page image in pixels. The `form_fields` key holds a list of entries for the individual fields. The outline looks like this, with placeholders in parentheses:

```
{
  "pages": [
    {
      "page_number": 1,
      "image_width": (first page image width in pixels),
      "image_height": (first page image height in pixels),
    }
    // additional pages
  ],
  "form_fields": [
    // form field entries
  ]
}
```